**We're moving Claude Code from the Anthropic Console to a cloud provider. Will I have to switch prompt caching on again after the move?**

You shouldn't need to, because prompt caching is enabled by default for Claude Code on Amazon Bedrock, Claude Platform on AWS, Google Cloud's Agent Platform (formerly Vertex AI) and Microsoft Foundry. That matches the default on the Anthropic Console that you are leaving, and also the default on Claude for Teams and Claude for Enterprise.

The prompt caching default therefore doesn't separate these options. The things that do change with the move are billing, regions, authentication, cost tracking and enterprise features.